**When an agent goes silent across many tool calls**

A coding agent built on the Claude API with Claude Sonnet 5.6 may read file after file while the user sees little commentary on what it is doing. The length of the chain is a known cause: as Claude Sonnet 5.6 and the other supported models run long sequences of tool calls, they write fewer short notes between those calls. Claude Platform calls such notes progress updates, a beta feature that returns them as `thinking` blocks. The example named "Reminding a quiet agent to send progress updates" addresses this silence.